**How to adjust the commercial-legal plugin after setup**

The commercial-legal plugin from Anthropic's claude-for-legal repository stores its settings in the Commercial Contracts Practice Profile, which the cold-start-interview skill writes. You can change it by hand or by command.

**Edit the file directly.** Open `~/.claude/plugins/config/claude-for-legal/commercial-legal/CLAUDE.md`. All of the plugin's skills read this file before acting, so a single fix reaches all of them.

**Skip routing confirmation.** Routing is the choice of which skills run on a contract. Under Review preferences the profile starts with confirmation switched on:

```
confirm_routing: true   # Set to false to skip routing confirmation and proceed automatically
```

**Change how an NDA triage ends.** The `closing_action` setting, under NDA triage preferences, holds the instruction you want appended to every NDA triage output. The template's example instruction is "Forward this output and the NDA to your contracts manager."

**Tune the playbook monitor.** Two values appear under Playbook monitor settings:

```
pattern_threshold: 5
lookback_months: 12
```

Raise the threshold if your deal volume is high and you want fewer proposals with more confidence behind them. Lower it if you want earlier signals.

**Use a command for larger changes.**

- To re-check the status of integrations, run `/commercial-legal:cold-start-interview --check-integrations`.
- To go through the interview again, run `/commercial-legal:cold-start-interview --redo`. You see a diff before the file is overwritten.
- To build a playbook side that is not yet configured, run `/commercial-legal:cold-start-interview --side sales` for deals where your company is the vendor, or use `--side purchasing` for deals where it is the customer.